**Folder paths and a user name in requests to the inference provider**

Folder paths and a user name are among the session details that can reach the inference provider from Claude Desktop on 3P with Microsoft Foundry. They travel in every request of a certain kind of session, as part of a description of that session. The sessions concerned are those that ask the provider to review shell commands: Claude tab sessions in **Manual** mode, on Claude Desktop 19.39161.1 or later.